Some applications need their own code to execute just before a Claude API request leaves through the HTTP client, and again just after the HTTP client gets the response back. The Anthropic SDK covers both points with a single hook. That hook is called middleware, and the term interceptor is used for it as well.